**How to adopt a newer model on Amazon Bedrock with a self-hosted Managed Agents server**

These steps are for a self-hosted Claude Managed Agents server whose `inference.provider` setting is `bedrock`, when the model you want came out after the server's release.

1. **Save the agent first.** Name the model by its Claude API ID. Configuration is usually unnecessary on `bedrock`, as it is on `anthropic`, because the server discovers the model in the provider's model list. If the save succeeds, the server has found the model.

2. **Read the error if the save fails.** The message `model is not supported` tells you the server hasn't found the model. Two causes are worth checking: an unreadable model list, and a model that Amazon Bedrock lists under a different ID.

3. **Check access to the list.** Examine the list permissions, then the `inference.list_models` setting. These are the two things to check on `bedrock` when the server can't read the list.

4. **Compare IDs.** An inference profile is an Amazon Bedrock resource with its own ID. See whether the model has one whose ID begins with your `model_id_prefix` value. When no profile matches the prefix, Amazon Bedrock is listing the model under another ID, and you resolve that by mapping the model ID.

5. **Restart and retry.** Restart your servers after any settings change, then save the agent again.

A saved agent still depends on your account having the model enabled. A missing model appears as a `session.error` on the first turn that uses it.